Editors working with a screenplay-notes tool on Claude Opus 5.5 keep the current draft pinned at the top of the chat, and the app rewrites that pinned text every turn. Long sessions also shed their oldest messages.

Both patterns are tier 3, or recurring, causes of preserved-thinking breaks on the Claude API, where an edit to earlier content invalidates the `thinking` blocks after it. The tier has four members:

- tail-kept compaction, which summarizes old turns and keeps the recent ones
- background compaction, where a second request writes the summary while the session continues and it is then swapped in
- rolling truncation
- a pinned document rewritten every turn

These recur on every conversation that reaches them, so the guidance is to measure the drops and then decide. The `drop_block_probe.py` script reports drops per turn and per conversation.